Two agent runs with matching token counts can differ in price if one writes its prompt cache for 1 hour and the other for 5 minutes, since the longer duration has the costlier cache writes. Time spent running is billed as well, though in Claude Fable 5.2's solo runs of Anthropic's internal defect-search benchmark it was under 0.2% of a run's cost and was omitted. Tokens with prompt caching plus session runtime together make up the list cost of Claude Managed Agents sessions.